**Matching a need to a Claude customization**

Someone who wants Claude to reach a tool or a source of data needs an MCP connector. Someone who wants Claude to carry out a task in their own way, or in their team's way, needs a skill. When the goal is a single install that brings several pieces at once and can be passed along to others, the answer is a plugin, which bundles skills, MCP connectors, commands, and agents together.